**Finance wants to close the books. On which day does Anthropic lock a month's project spend in the Usage and Cost Analytics API?**

There is no such day. Reports by project and project tag (beta, header `analytics-usage-cost-2026-08-24`) have no fixed date that marks a month as final, so rows for a past month can still change.

Two checks that look like proof of completeness aren't. A month's rows can add up to the total and still be incomplete. The response's `data_refreshed_at` timestamp (`dataRefreshedAt` in Java and PHP, `DataRefreshedAt` in C# and Go) can also fall after the month's end while the month remains incomplete. Usage and cost can change later under the API's data freshness rules.